**Worked example: one member on a subdomain in the Compliance API Activity Feed**

A company has a parent organization with two linked organizations. It has verified `example.com` only. Dana, a member, uses an address at `eu.example.com`. An administrator reads `GET /v1/compliance/activities` to see what the feed holds about her.

Many of Dana's personal actions fall on the account-level list, which covers activities that belong to an account instead of an organization. That list has email-link and social sign-ins (`magic_link_login_succeeded`, `social_login_succeeded`), `user_logged_out`, `account_deleted`, trusted-device events (`trusted_device_enrolled`, `trusted_device_credential_rotated`, `trusted_device_revoked`), step-up verification (`step_up_authentication_succeeded`, `step_up_authentication_failed`, `step_up_credential_enrolled`) and `claude_user_settings_updated`.

With the parent key, the administrator finds a `trusted_device_enrolled` entry from October 2026. It can exist because the feed could record such activities for unverified domains until about 17:00 UTC on November 13, 2026, and those entries stay. A key for one linked organization would not return it: account-level activities reach parent keys only, while a linked organization's key gets copies of sign-ins and sign-outs. A standalone organization with no parent gets no account-level activities.

Other entries sit outside these rules. The `sso_login_*` types are not on the list, and a `claude_user_settings_updated` entry with an `organization_id` belongs to that organization. Separately, the feed shows the Microsoft Purview sensitivity labels (MIP labels) of files that members upload to a chat or project.

To record Dana's future device events, the company must verify `eu.example.com`. The parent requires SSO, so the new domain would require it for the same products. Members and non-members with addresses there would have to use SSO, and anyone not set up in the identity provider would be unable to sign in.